Nadia connects her billing backend to a partner's Model Context Protocol (MCP) server. She would like her service to prove who it is by signing something with a private key, and she has started sketching a signed-message format of her own.

She does not need to design one. The MCP OAuth Client Credentials extension (`io.modelcontextprotocol/oauth-client-credentials`) supports JWT Bearer Assertions, its recommended credential format, and RFC 7523 specifies them (https://datatracker.ietf.org/doc/html/rfc7523). The client signs a token with its private key, and the authorization server validates the signature with the client's registered public key.

The token request carries `grant_type=client_credentials`, `client_assertion_type=urn:ietf:params:oauth:client-assertion-type:jwt-bearer`, the signed JWT in `client_assertion`, and the MCP server URI in `resource`. Typically `iss` and `sub` hold the client ID. Nadia can use `PrivateKeyJwtProvider` in the MCP TypeScript SDK or `PrivateKeyJWTOAuthProvider` in the Python SDK. The extension is opt-in, and client support varies.